A database engineer keeps PostgreSQL passwords in `~/.pgpass` and has a GitHub token exported in her shell. She lets Claude Code run scripts in its sandbox and wants both secrets out of their reach.

She adds two `deny` entries to the `sandbox.credentials` setting:

```json
{
  "sandbox": {
    "credentials": {
      "files": [{ "path": "~/.pgpass", "mode": "deny" }],
      "envVars": [{ "name": "GITHUB_TOKEN", "mode": "deny" }]
    }
  }
}
```

The first entry hides the file's contents. The second removes `GITHUB_TOKEN` from the environment that sandboxed commands start with.

The two protections don't behave alike if she later disables filesystem isolation with `sandbox.filesystem.disabled`. The `deny` file protection is part of the filesystem layer, so it would stop applying to `~/.pgpass`. The `envVars` entry would keep applying, and `GITHUB_TOKEN` would stay removed.